**Must refusal retries be written in application code?**

A team planning for declined requests on the Claude API may assume its client has to catch each one and resend it to another model. Client code is one valid place for that step, but the retry can also run server-side. In both arrangements the trigger is the same event, Claude declining to respond, which the Messages API reports as the `refusal` stop reason. The model that receives the second attempt is known as the fallback model.